# Worked example: recalibrating Code Review for a docs repository

A team keeps its documentation in a dedicated repository and uses Code Review in Claude Code on its pull requests. It has two complaints: minor wording problems arrive marked 🔴 Important, and some findings about how sample code behaves turn out to be wrong.

**Severity.** Code Review's default calibration targets production code. A docs repository, like a config repository or a prototype, might want a much narrower meaning for Important. The remedy is to state in `REVIEW.md`, the file of review-only instructions, which classes of finding are Important and which are Nit at most.

**Wrong findings.** `REVIEW.md` can demand evidence before a class of finding is posted.

The team commits this file at the repository root:

```markdown
# Review instructions

## What Important means here

Reserve Important for instructions or code samples that are incorrect.
Wording, style, and naming suggestions are Nit at most.
Treat any `CLAUDE.md` violation as Important.

## Evidence

Behavior claims need a `file:line` citation in the source, not an
inference from naming.
```

The last line of the severity block shows that recalibration can escalate a class of finding as well as demote one.

**How the text is used.** The agents that find issues and the agents that verify them are given the file's contents as the repository's review instructions, together with Code Review's default guidance. The step that writes the final review consults the file before it settles severity and writes the summary.

After merging, the team protects its default branch, because some `REVIEW.md` instructions need the root file on a protected default branch.